Rafael locked down the command line last week so that engineers' Claude Code sessions run only through the company's Claude apps gateway. He tested terminals and nothing else, assuming the desktop app was a separate matter. Now an operations manager asks whether her Cowork sessions are affected.

They are. Once `allowedProviders` is set in Claude Code's `managed-settings.json`, Claude Desktop's Cowork and Code tab sessions must also match the list. Rafael used `"allowedProviders": ["gateway"]`, which requires Claude Code v2.1.285 or later.

What he adds depends on how Claude Desktop is signed in. Through the gateway, sessions already count as `"gateway"` for users whose policy delivers settings under the `code` key; other users need `"customEndpoint"` plus the gateway's URL pinned as `ANTHROPIC_BASE_URL` in the file's `env` block. Signed in to claude.ai, Cowork needs `"anthropic"`, which also allows Claude Code sessions that connect directly to Anthropic.